**`sessions.archive` and `environments.archive`**

These two Python SDK calls clean up after a Claude Managed Agents run (beta). `client.beta.sessions.archive` takes the session ID, and `client.beta.environments.archive` takes the ID of the environment the session ran in. Wait until the session reaches idle status first, then archive the session followed by the environment. One way to wait is to poll the session:

```python
import time

BETAS = ["managed-agents-2026-04-01"]
session = client.beta.sessions.retrieve(session.id, betas=BETAS)
while session.status == "running":
    time.sleep(1)
    session = client.beta.sessions.retrieve(session.id, betas=BETAS)

client.beta.sessions.archive(session.id, betas=BETAS)
client.beta.environments.archive(env.id, betas=BETAS)
```